**Q: Is the limit on progress reminders a total for the whole conversation, or does it start over at some point?**

**A:** It starts over whenever Claude speaks. Anthropic's Python example tracks two counters. Five silent steps in a row trigger a reminder, sent as a turn-scoped system message (beta `mid-conversation-system-clear-at-2026-08-21`) that lasts until the next user message. Sending one zeroes `quiet_steps` and adds one to `reminders`, which tops out at three while the agent stays quiet. A step with visible text or a progress update (`spoke` is true) clears both. `REMINDER` holds the reminder text.

```python
QUIET_LIMIT = 5
MAX_REMINDERS = 3

if spoke:
    quiet_steps = reminders = 0
else:
    quiet_steps += 1
if quiet_steps >= QUIET_LIMIT and reminders < MAX_REMINDERS:
    messages.append(
        {"role": "system", "content": REMINDER, "clear_at": "next_user_message"}
    )
    quiet_steps = 0
    reminders += 1
```